Priya roasts coffee in small batches for friends and neighbors. People keep asking where they can order it, and she has no website, only an idea for a small business and a list of three blends.

The Shopify plugin for Claude, listed in the Claude marketplace, addresses someone at this starting point. According to its listing, a user can turn a small business idea into an ecommerce website, meaning a site that sells goods online, with Shopify's AI store builder. The listing lays out four steps:

1. Describe what you sell.
2. Create your store.
3. Add products.
4. Sell online.

In Priya's case, the description covers her small-batch coffee, and the products to add are her three blends. An existing Shopify store isn't the starting point on this path, since creating the store is one of the steps.